An agency builds product-description generators for online shops. One client, a furniture retailer, buys its cloud services from Google Cloud. Another, a sporting-goods chain, is on Azure. Each has asked that Claude usage be billed through the cloud it already uses.

Claude is offered on both clouds, and each client keeps its existing account and billing.

For the furniture retailer, the offering is Claude Models on Google Cloud. It is operated by Anthropic or Google, and billing goes through Google Cloud.

For the sporting-goods chain, the offering is Microsoft Foundry. It serves Claude on Azure-native endpoints, and charges are billed through the Azure Marketplace.

The agency's developer therefore plans two deployments: one targeting Claude Models on Google Cloud and one targeting Microsoft Foundry, each under the client's own cloud account.